The Common Room plugin's weekly-prep-brief skill has a briefing guide with a list called Week Overview Priorities, which names situations that Claude is to flag prominently at the top of the brief. The list opens with a trial expiring within 7 days, a renewal due within 30 days, or detected churn risk signals, meaning signs that a customer may leave. Its next item covers open critical support tickets and unresolved escalations.